**Asking follow-up questions in the same execution environment**

A chat application built on Agent Skills often wants the second message handled in the container where the first one ran. The Claude Messages API supports this when the follow-up repeats the Skills and the code execution tool and adds one value from the earlier response. In this Python SDK snippet, `response1` is that earlier response and `messages` is the updated conversation:

```python
container = {
    "id": response1.container.id,
    "skills": [{"type": "anthropic", "skill_id": "xlsx", "version": "latest"}],
}
response2 = client.messages.create(
    model="claude-opus-5-6",
    max_tokens=4096,
    container=container,
    messages=messages,
    tools=[{"type": "code_execution_20250825", "name": "code_execution"}],
)
```

The added value is the container ID, sent as `id`.